In its "Get the Data" step, the create-viz skill of Anthropic's Data Analyst plugin (knowledge-work-plugins repository) handles three cases. If a data warehouse is connected and the data needs querying, Claude is told to write and execute the query, then load the results into a pandas DataFrame. If the user pasted or uploaded data, Claude parses it into a DataFrame and cleans it as needed, with type conversions and null handling. If the data comes from a previous analysis in the conversation, Claude references that existing data.